**Q: Where does the federation profile go in a CI job?**

*Service account, issuer and rule all exist already. What's left before the Anthropic Terraform provider can authenticate to the Claude API from my pipeline?*

Those three objects complete the Workload Identity Federation setup, so three steps remain:

1. Have the job save the workload's identity token to a file. Where that token comes from depends on your identity provider.
2. Write a federation profile, a file that names your rule, service account, organization and token file. Save it as `configs/<name>.json` in the configuration directory.
3. Set `ANTHROPIC_PROFILE` to `<name>`. A file saved as `configs/ci.json` means `ANTHROPIC_PROFILE=ci`.

Also remove `ANTHROPIC_API_KEY` and `ANTHROPIC_AUTH_TOKEN` from the job. Either variable wins over the profile without a warning unless the provider block sets `profile`.